Output as long as 300k tokens is possible on the Message Batches API as a beta capability for nine Claude models. They are Claude Opus 4.6, Claude Opus 4.7, Claude Opus 4.8, Claude Opus 5, Claude Opus 5.5, Claude Sonnet 4.6, Claude Sonnet 5, Claude Sonnet 5.5, and Claude Haiku 5.5, a group that leaves out Claude Mythos 5. The higher limit is enabled with the beta header `output-300k-2026-03-24`.